The OAuth beta header of the Claude API is written `anthropic-beta: oauth-2025-04-20`. Two client libraries, the Python SDK and the TypeScript SDK, attach it without being asked. They do so whenever the credential they authenticate with is an OAuth token or a federation token. A hand-written HTTP call gets no such help, and adding the header is worth trying there if the call answers 401.